# Glossary: terms for calling the Claude API with Idira Secure Workload Access

**Secure Workload Access (SWA).** The SPIFFE implementation inside Secrets Manager, a product of Idira, the company formerly called CyberArk. SWA assigns each workload a SPIFFE ID.

**JWT-SVID.** A SPIFFE Verifiable Identity Document in JSON Web Token form. SWA issues it, it holds the workload's SPIFFE ID, and it is short-lived.

**SWA Agent.** The component that must run on the workload's host. Wherever it runs (a Kubernetes pod, a virtual machine or a bare-metal server), the workload can federate to the Claude API.

**Workload Identity Federation (WIF).** The Claude Platform feature that accepts the JWT-SVID and returns an Anthropic access token in exchange.

**Node group template.** The pattern from which a SPIFFE ID is filled in. For Unix hosts the default is `spiffe://<trust-domain>/<node-group>/workload/<identifier>`. A custom template, or an ID that contains a pod or container name, is a special case to check before starting the standard setup.

**Federation issuer, federation rule, service account.** The three Claude Platform resources that the workload needs. The issuer registers the SWA trust domain's issuer URL, the rule matches the workload's SPIFFE ID, and the service account is the identity that the workload acts as. Whoever does the setup needs Claude Console permission to create all three kinds.

**spiffe-helper.** A program that keeps a current JWT-SVID in a file for the Anthropic SDK to read. Read access to that file must be limited to the workload, because any process that can read it can call the Claude API as that workload.

**Token provider.** The alternative to the file: a function passed to the SDK that fetches the JWT-SVID in the application's own code. It needs a third-party SPIFFE library and isn't available in every language.